**Q: I saw something called "Convex Backend" in the Claude marketplace. Is that one of Anthropic's own plugins?**

No, the Claude marketplace listing credits Convex as the maker of the Convex Backend plugin. Convex describes it there as a Convex backend skill for building backends that are reactive, type-safe and production-grade. In other words, it is a skill packaged as a marketplace plugin, it comes from the Convex team, and its purpose is to help Claude with backend work done on the Convex platform.